**Checking which Claude Haiku 5.5 rate a document will get**

*My leases are all different lengths, and I know Claude Haiku 5.5 gets more expensive for really long prompts. How can I tell which side of the cutoff a given lease lands on?*

Use token counting, and specify the `claude-haiku-5-5` model when you do. The count shows which prices apply to that document.

The cutoff is 100,000 tokens. Above it, Claude Haiku 5.5 bills its long-prompt prices of $0.50 USD per million input tokens and $2.50 USD per million output tokens. At 100,000 tokens or below, the rates are $0.10 USD for input and $0.50 USD for output, again per million tokens. Compare each lease's count with that threshold and you know which pair of rates to put in your budget.